**Q: The reply matched my schema and `stop_reason` was `end_turn`. Can my app act on the data automatically now?**

Verify the important details first. With the Claude API's structured outputs, where a JSON schema is sent in the `output_config` parameter, a finished reply from Claude Opus 5 (`claude-opus-5`) follows the schema, and `end_turn` confirms that Claude finished. The finished JSON can still contain a wrong detail.

Consider an app that turns tenants' messages into repair tickets with a `unit` field for the apartment. A complete ticket could name the wrong apartment. Before sending a worker, the app should check that the tenant lives in the apartment on the ticket. Apply the same kind of check to the details that your own app acts on.